# Review comments on a draft internal guide to Anthropic support for Claude

A colleague drafted a short wiki page on contacting Anthropic support. Four lines need correction.

**Draft: "Keep the chat window open until someone replies."**
This is unnecessary. Every reply appears in the support messenger and is also sent by email, so the window can be closed at any time. The email goes to the address on the Claude account that was signed in when the conversation started, and a reply to that email continues the same conversation.

**Draft: "Chats you open in the messenger are shared with your team."**
A conversation begun in the messenger contains only the person who began it. To include the affected user or an IT admin, reply from the email thread and cc them. Their answers become part of that conversation.

**Draft: "If you can't log in, support can't help."**
People locked out of a Claude account can still get assistance with account deletion, data exports and subscription support. They click the message icon in the lower right corner of the Help Center, start a conversation and choose "I can't login."

**Draft: "Contact routes are identical in every country."**
Three regions have dedicated channels. EU users have a designated single point of contact under the DSA. UK users can report non-compliance with UK OSA duties through "Report a concern," which includes illegal content safety duties, content reporting obligations, freedom of expression and privacy, and the use of proactive technology by Anthropic in breach of its Terms of Service. Australian users have a route for reporting non-compliance with the DIS Standard.